A scheduling tool for dance studios needs a small job that collects each message Anthropic sends about its flagged cases. The developer looks for a last-modified timestamp to use as a checkpoint and finds none.

These messages are Safety Notices, and they never change, so they have no `updated_at` field and the list has no `order_by` parameter. In the Safety Cases API, a beta part of the Compliance API, the job polls `GET /v1/compliance/review/notices` with `created_at[gte]` and `order=asc`. It stores the largest `created_at` it has read for use in the next run. Paging works as it does for Safety Cases: send `next_page` as `page` until `next_page` returns `null`. Results can repeat, so the job matches Safety Notices by `id` instead of treating each result as new.